**Security briefing: who can influence the agent in the Linear quickstart**

This briefing covers the bridge in `managed-agents/linear` (anthropics/claude-quickstarts), which lets Linear users @mention a Claude Managed Agent and receive its reply as a comment. Two groups besides the operator can affect what it does.

*People with access to the Linear workspace.* They write the issue title, description and comments, and those are the prompt. `src/agent.ts` wraps each piece in a tag such as `<linear_issue_description>`, and the system prompt instructs the agent to treat tagged text as data. According to the quickstart's skill.md, this lowers the odds that an injected instruction is followed and does not remove them.

*People with credentials for the same Anthropic workspace.* They can start a session on the same agent with any `linear_session_id` and `linear_org_id` in its `metadata`. A handler that trusted those keys would post their text into an issue under the bridge's token. Checks on `session.agent.id` and `session.environment_id` are only a first filter, as agent IDs are not secret.

*What a hostile issue can reach.* The agent has the full toolset (`bash`, web fetch) in a sandbox with unrestricted egress, and no person approves a step. `agents/linear-assistant.md` sets this on the toolset:

```
permission_policy: {type: always_allow}
```

The reason is that the bridge has no approval surface. An `always_ask` tool idles the session to wait for confirmation, the idle webhook fires, and the bridge posts whatever partial text exists.

*Recommended posture.* skill.md compares the setup to running a script a stranger wrote. Keep secrets out of the sandbox. Scope the credentials of any mounted repo or MCP tool to what a hostile issue should be able to touch. Networking can be set to `limited` with an allowlist in `environments/linear-assistant.yaml`. If an approval flow is added (Linear's `elicitation` activity plus `user.tool_confirmation`), return the risky tools to `always_ask`.